**Q: We're designing a Claude-powered service from scratch and want good cache hit rates from day one. What should the architecture review cover?**

Cover three things, all of which follow from one rule. Prompt caching in the Claude API matches on the request prefix, and any byte change in that prefix invalidates everything after it.

- **A frozen system prompt.** Keep it identical across requests, without `datetime.now()` or a UUID inserted into it.
- **A deterministic tool order.** Send the same tools in the same order each time; a varying tool set breaks the match.
- **Placement of volatile content.** Decide where changing content sits, because whatever follows a change is invalidated.

Setting `cache_control` alone doesn't guarantee hits. If `response.usage.cache_read_input_tokens` in the Python SDK is zero across repeated requests that should share a prefix, something is silently invalidating the cache.